**Q: Quick check before I start with the QuickDesign CLI: signing in is something I do once in the browser, not before every generation, correct?**

That's correct. The QuickDesign CLI skill in the claude-plugins-community repository describes authentication as a one-time browser flow, and you start it from the terminal with this command:

```bash
quickdesign auth login
```

It is the first entry in the skill's quick-start commands, ahead of the image and video examples. The CLI wraps QuickDesign's hosted models so that a Claude session can produce videos and images from Bash without managing API keys, polling or storage upload.